Agent identity is the access model used by Claude Tag, Anthropic's "multiplayer" AI experience in which Claude sits in a shared channel alongside many people at once. Under this model Claude has its own accounts for the tools it uses. An admin sets those accounts up and they are tied to the workspace, so Claude draws on tools and context that belong to the workspace instead of to any one individual. The effect is to move permissions from per-user to per-channel.